**We're a Google Cloud shop. Does the Anthropic Terraform provider expect state in S3, or do we have other choices?**

S3 is only one example. On Google Cloud, use GCS with a customer-managed key. The example remote backends for Anthropic Terraform provider state are:

* S3 with a KMS key and least-privilege IAM
* GCS with a customer-managed key
* HCP Terraform

Picking a product from this list isn't sufficient by itself. Whichever backend you choose, configure it so that only the pipeline that applies the configuration can read the state. It should also be encrypted, versioned, access-logged and access-controlled, and it should have locking.